A conversation that was cached on one Claude model can be billed as a cache write again when a refusal sends it to another model. Claude Platform removes that second caching cost by repricing the tokens that the refused request read from cache: the retry pays the new model's cache read rate for them instead of its write rate. The read rate is not one fixed number, because it differs by model. This repricing is free to use and is in beta under the name fallback credit.